An MCP client may not cancel a request that it never issued, nor one that it believes has already finished. Both limits come from a MUST-level rule in version 2026-07-28 of the Model Context Protocol (MCP): the only valid target is a request previously issued by that client and thought to be in progress. The rule governs which ID goes into `requestId` when the client sends `notifications/cancelled`.